**Why files from outside the permitted folders can appear on a device**

Suppose someone ran Claude Code in a terminal on an SSH host and the session read a file outside the folders that an administrator permits. If a user then resumes that session with `/resume` in Claude Desktop on Amazon Bedrock, the file's contents can arrive on the device inside the copied conversation. Terminal sessions aren't bound by the folder list, which governs just the folder that the user picks. That list is `allowedWorkspaceFolders`. Resuming needs a Linux or macOS host and Claude Desktop 6.28899.6 or later.